Imagine a Claude API application with tools for billing, scheduling, and inventory, where a given user request concerns only one of those areas. Its developer would like the relevant tool to be discovered and loaded when the need for it arises. Finding tools and bringing them in on demand is the purpose of a dedicated Claude Platform feature, and that feature is called the tool search tool.